**Q: I gave Claude a tough task from my lab a while back and it flopped, so I wrote that use off for good. Fair?**

Writing it off permanently is premature. The key takeaway of "Find the limit," a lesson in Claude Academy's AI Fluency for Scientists (beta), is that what AI can do keeps changing and keeps getting better. AI can often do a task today that it failed at the last time you tried. The lesson's advice is to try again on the newest model: open a new chat, pick the most capable model in your list, give it the hard task in one short prompt, and see how far it gets.